**The Inspector panel in the Claude Console**

The Inspector panel was one of three parts of the session viewer redesign that reached the Claude Console on August 19, 2026. It showed session details and cost, raw events, per-tool statistics, mounted resources, and per-thread activity. The other two additions were a timeline minimap and a transcript organized into groups by model request.